A wholesaler billed Gus's hardware store for twelve cases of paint, and only ten arrived. Gus wants to pay for the ten now and hold back the rest.

Paying part of a bill is called a short pay, and the ap-processor skill in Anthropic's Small Business plugin lays out how Claude should handle it. Claude is told to record both the amount being paid and the amount held. It then drafts a note to the vendor explaining the short pay, citing the invoice number and the specific line in question. Before writing, it is instructed to read the shared voice profile at this path, relative to the skill's Payment Run reference file:

```
../../../shared/voice-profile.md
```

The note is held for approval, so it waits until Gus agrees to it. His draft would name the wholesaler's invoice number and point to the paint line where the count was wrong.